**Finance question: long prompt, a few words of output, then a refusal. What's billed?**

Our app sends Claude big documents and streams the reply. Now and then a safety classifier stops the response after a sentence or so. I told finance that we'd pay only for those few output tokens. Was I right?

**Answer:** You left out the input. When a Claude API stream is refused partway through, billing covers both the request's input and the output generated up to the point of refusal. In your case that means the full document you sent plus the sentence that streamed. Discarding the partial text from the screen, which your app should do, doesn't change the charge. A refusal that happens before any output is a separate case, covered under refusals and fallback pricing.